**Six measures of agentic coding's impact, compared**

In "Scaling agentic coding across your organization," Anthropic lists six ways that teams are measuring what agentic coding does for them. The table sets each one beside what the guide says it captures.

| Measure | What it captures, according to Anthropic's guide |
|---|---|
| Sprint throughput | The correlation between agentic coding adoption and feature delivery speed |
| Time-to-completion | How long standard tasks take before adoption and after it |
| Migration acceleration | Reduced time to move off legacy codebases and onto modern systems |
| Developer satisfaction surveys | Less time on repetitive tasks and more time on more thoughtful design work |
| Onboarding speed | New hires' time to productivity |
| Cross-team collaboration | Less reliance on developers to prototype and test products before deployment |

Only one of the six comes with a stated qualification about who uses it. The guide attributes the sprint throughput approach to teams with mature DevOps practices, which are the ones it describes as correlating adoption with delivery speed.

The measures also differ in their subject. Sprint throughput, time-to-completion and migration acceleration follow the work itself: features delivered, standard tasks finished and legacy code left behind. The other three follow people. Satisfaction surveys cover how developers spend their time, onboarding speed covers people who have recently joined, and cross-team collaboration covers how much others depend on developers for prototypes and tests ahead of deployment.